A print shop's assistant has stopped to ask permission before submitting a large poster run, and the manager wants either to answer or to call the work off. The developer wonders what can still be sent to a job in that paused condition.

Claude Managed Agents accepts four settle events there. They resolve work already in progress instead of starting new work:

- `user.tool_confirmation`
- `user.tool_result`
- `user.custom_tool_result`
- `user.interrupt`

These are accepted even when a session is waiting on the client (`stop_reason: requires_action`) or paused at its budget (`budget_reached`), the two states in which other events aren't. The manager's answer goes in as `user.tool_confirmation`, and the stop button sends `user.interrupt`. A `user.message` isn't a settle event, although with async tools a session waiting on the client usually accepts one too.